When the target namespace is missing, Dmitri wants his launch script to give up at once. His `exit 2` used to do that, but after a teammate's change the session keeps being retried.

The script is a shell `spawn-runner` hook, which starts runners on demand in Claude Code self-hosted environments (public beta on Team and Enterprise plans). The teammate added these lines to keep transient failures retryable:

```bash
set -e
PERMANENT=; permanent() { printf '%s\n' "$*" >&2; PERMANENT=1; exit 2; }
trap 'rc=$?; [ "$rc" -eq 0 ] || [ -n "${PERMANENT:-}" ] || exit 1' EXIT
```

With this trap set, a bare `exit 2` or higher becomes exit 1, the retryable status. For an error that no retry can fix, Dmitri calls `permanent` with the reason:

```bash
permanent "namespace claude-runners does not exist"
```

The call must be in the main shell, not inside `$( )`, `( )`, or a pipe.